`body=` on `client.get`, `client.post`, `client.put`, `client.patch` or `client.delete` is affected by the `anthropic` Python SDK upgrade from 0.x to 1.x when its value is raw `bytes`. The bytes can come from a `b"..."` literal, from the result of `.encode()`, or from a variable that holds bytes. Each of these 0.x calls belongs on the upgrade checklist:

```python
client.post(..., body=b"...")
client.put(..., body=text.encode())
client.patch(..., body=payload_bytes)
```